When a Zoom Contact Center integration takes the form of an app inside the Zoom client, it has to get engagement information and organize the state that it holds. The Zoom plugin for Claude answers both points in its Contact Center Integration guide: the app works through engagement APIs and events, and its state is kept per engagement using the identifier `engagementId`.